A finance lecturer is drafting a class on how the measurement of risk has changed. He wants to show students how an AI company places its own work within that history.

Anthropic's article of August 6, 2026 on Millennium's digital risk analyst offers a one-sentence account: "Investment firms have spent decades using technology to improve risk measurement, moving from traditional assessments to more complex real-time scenario analysis." The article uses this as the setting for the digital risk analyst, an AI teammate that Millennium and Anthropic were co-developing, powered by Millennium's proprietary data and Claude and designed to tackle critical workflows. On his slide, the lecturer can mark the starting point as traditional assessments, the direction of travel as more complex real-time scenario analysis, and the time span as decades, crediting the summary to Anthropic.